**Q: I'm new to this and writing a parser. What does the JSON look like when I list an organization's users with the Claude Compliance API?**

A response from `GET /v1/compliance/organizations/{org_uuid}/users` has three top-level fields. `data` is an array of objects, one per member. `has_more` is a boolean that tells you whether more records exist beyond the current result set. `next_page` is the token for the next page, and it is either a string or null, so your parser needs to handle both.

```json
{
  "data": [
    {
      "id": "user_01WxYzAbCdEfGhJkMnPqRsTu",
      "created_at": "2025-03-12T18:22:41.123456Z",
      "email": "jane.doe@example.com",
      "full_name": "Jane Doe",
      "organization_role": "admin"
    }
  ],
  "has_more": true,
  "next_page": "cGFnZV90b2tlbl9leGFtcGxlXzE3MzQ1Njc4OTA="
}
```

The `next_page` value goes into the `page` query parameter of your next request.